A network team asked to support a Claude Enterprise MCP tunnel will want to know which hostnames are involved, which ports are used, and which settings apply to a forward proxy. Claude uses the tunnel to reach an MCP server, so these details matter to whoever runs it, whether it was set up with Helm or with Docker Compose. Hostnames, ports, and forward proxy settings together form the tunnel's network requirements, described in a reference topic of that name.